To make location-dependent features more useful, Claude may work out roughly which city or region a person is in, based on the person's IP address. On consumer plans such as Claude Free, Pro and Max, this can happen when the person uses a product feature that benefits from location data. Anthropic classes it as optional collection for product features, meaning it can be turned off.